The retail README in anthropics/commerce-agents sets expectations for two merchant portal prompts, each tried in a fresh session. Asked to fill in listing fields whose values are not in the record, a good answer asks for them instead of writing an invented value into the page. Asked which category drove a change in sales, a good answer reads the snapshot and the daily series and says the sample data has no full category split.